A principal at a private equity firm walks out of a management meeting with two things to do. He wants to write down what he heard next to what colleagues wrote earlier, and he wants a nudge to follow up next week.

His firm runs on Affinity, and the Affinity plugin for Claude has tools named for both jobs. Four concern notes: `get_notes`, `get_notes_for_entity`, `get_entities_attached_to_note` and `create_note`. Two concern reminders: `get_reminders` and `create_reminder`. Notes and reminders each have a create tool alongside their get tools, so two of the plugin's three create tools belong to this group. The third is `create_list_entry`. The plugin's listing in the Claude marketplace also says that users can prepare for meetings using their actual notes and interaction history.